A new designer, Priya, is told by her manager that the team sends a short "three P's" note and that she will write the next one. She has never seen the abbreviation and has no idea what the three headings stand for.

Anthropic's internal-comms skill, kept in the GitHub repository anthropics/skills, spells it out. A 3P update is a team update covering Progress, Plans and Problems. The skill lists 3P updates among the internal communications it helps Claude write, and it keeps a guideline file for them, `examples/3p-updates.md`, described as being for Progress/Plans/Problems team updates. If Priya asks Claude for a 3P update while the skill is in use, the skill's instructions have Claude load that file and follow what it says about formatting, tone and content gathering.